Owen, a database developer at a travel agency, is designing a table to store which service accounts belong to which Claude workspace, and he needs column names before he writes the import.

The example 200 response of the Claude API's List Service Account Workspace Members endpoint (`GET /v1/organizations/workspaces/{workspace_id}/service_accounts`) shows what each `ServiceAccountWorkspaceMember` entry in `data` looks like:

```json
{
  "created_by_actor_id": "created_by_actor_id",
  "implicit": true,
  "service_account_id": "service_account_id",
  "type": "service_account_workspace_member",
  "workspace_id": "workspace_id",
  "workspace_role": "workspace_admin"
}
```

That gives Owen six fields: `created_by_actor_id`, `implicit`, `service_account_id`, `type`, `workspace_id` and `workspace_role`. In this example `type` has the value `"service_account_workspace_member"`, `implicit` is a true/false value, and the ID strings are placeholders. To fetch real entries he needs an OAuth access token with the `org:admin` scope; an Admin API key will not be accepted.